A customer experience director already had percentages for a board presentation but wanted to describe what actually changes for staff and customers when a bank adopts AI. Anthropic's customer story about N26 reports several such outcomes after the digital bank implemented Claude. Manual processing time and backlogs decreased significantly, which allowed teams to focus on higher-value work. Customers received faster answers and quicker resolution on critical issues. The accuracy and traceability of decision-making improved, meeting the high standards required in the highly regulated banking sector. The director sorted these into three groups for her slide: staff workload, customer speed and decision quality. She attributed each to Anthropic's account of N26.